**Decision guide: which Get Workspace request fits your platform**

The Claude API's beta Get Workspace operation, `GET /v1/organizations/workspaces/{workspace_id}`, returns one Workspace. Its curl request has three forms, and the right one depends on where you reach Claude. All three URLs end in the same route, and all three requests send `anthropic-version: 2026-10-21`. The host and the credentials differ.

Choose the first form if you call the Claude API directly. An API key goes in the `Authorization` header as a Bearer token.

```bash
curl https://api.anthropic.com/v1/organizations/workspaces/$WORKSPACE_ID \
    -H 'anthropic-version: 2026-10-21' \
    -H "Authorization: Bearer $ANTHROPIC_API_KEY"
```

Choose the second form on Claude Platform on AWS. The host contains your region, curl signs the request with AWS SigV4, and two more headers carry the session token and a workspace ID.

```bash
curl https://aws-external-anthropic.$AWS_REGION.api.aws/v1/organizations/workspaces/$WORKSPACE_ID \
    -H 'anthropic-version: 2026-10-21' \
    --aws-sigv4 "aws:amz:$AWS_REGION:aws-external-anthropic" \
    --user "$AWS_ACCESS_KEY_ID:$AWS_SECRET_ACCESS_KEY" \
    -H "x-amz-security-token: $AWS_SESSION_TOKEN" \
    -H "anthropic-workspace-id: $ANTHROPIC_AWS_WORKSPACE_ID"
```

Choose the third form on Google Cloud (Anthropic managed). The route sits behind a prefix that names your project, and the Bearer token is an application-default access token printed by gcloud.

```bash
curl https://claude.googleapis.com/v1/projects/$ANTHROPIC_GOOGLE_CLOUD_PROJECT/locations/global/claudeOrganization/invoke/v1/organizations/workspaces/$WORKSPACE_ID \
    -H 'anthropic-version: 2026-10-21' \
    -H "Authorization: Bearer $(gcloud auth application-default print-access-token)"
```

A short test separates them: an API key points to `api.anthropic.com`, AWS access keys point to the `api.aws` host, and gcloud credentials point to `claude.googleapis.com`.